Before family conferences, a third-grade teacher expects to be asked why a child landed in a certain group and whether the placement is permanent. Check P8 (flexible grouping) in Anthropic's `k12-lesson-differentiation` skill makes the teacher plan answer both questions. The plan's `Flexible Grouping` section has to state the evidence or basis used to assign students to each tier. Acceptable examples are a specific prior exit ticket, a diagnostic score, or the line "Default profile applied — no diagnostic data available". Leaving the basis blank or generic fails the check. The section must also say outright that tier assignments can be revised on formative evidence from this lesson, and that they are not a standing ability track.